Whether citations get verified in Anthropic's privacy-legal plugin depends on a connected research tool. If one is connected, citations are checked against a current database; if not, each one is flagged as unverified. Cowork users connect it through Settings → Connectors, while Claude Code users authorize it when a skill prompts them. Because this matters from the first data processing agreement (DPA) review or privacy impact assessment (PIA) onward, the plugin's cold-start-interview skill in the claude-for-legal repository has Claude ask for the connection before either one.